**Decision guide: discard, salvage or maintain a Claude artifact**

Kevin Martin's December 16, 2026 article "How the Claude Code team uses Artifacts" sorts artifacts, meaning the documents, dashboards, prototypes and small tools that Claude makes, into two groups. Ephemeral ones serve a brief purpose and are not maintained. Living ones give lasting value and are viewed often. The questions below apply that distinction.

**Will anyone return to it on an ongoing basis?**
If so, treat it as living, even when you are the only person who returns. Living artifacts need upkeep, which Martin describes as a named owner or a routine (a task Claude runs on a schedule). His sample request for a living artifact is:

```
Make an artifact my team can use daily. Pull live data from [connector], and show when the data was last refreshed.
```

**Has it served its one moment?**
Then it is ephemeral and can be let go, after one check. Martin advises looking first at whether the prompt or the layout is worth saving for reuse.

**Is the data a snapshot while the structure is still useful?**
Consider moving the structure somewhere permanent. Martin reports such a case from a user researcher, whose artifact for exploring free-text survey answers started out as a snapshot. The topic list and the filters deserved to be kept, so they were moved into the team's permanent research tool the following day.

**Is the answer changing?**
That can happen. According to Martin, artifacts sometimes start as one kind and drift into the other.